# Code review: a helper that forces a bundle upload for Claude Code cloud sessions

The change adds this line to a team's helper script:

```bash
CCR_FORCE_BUNDLE=1 claude --cloud "Run the test suite and fix any failures"
```

**Comment 1: the variable is the right one.** A bundle is a package of the local git repository that Claude Code uploads for a cloud session. `CCR_FORCE_BUNDLE=1` makes Claude Code upload one even when it would otherwise clone from the remote.

**Comment 2: new test files will be missing.** From a full clone, the bundle carries the repository history across all branches plus uncommitted changes to tracked files. Untracked files stay behind. Anyone who has just written a new test should run `git add` on it first, or the cloud session won't see it.

**Comment 3: results differ by platform.** On macOS, Linux, and WSL, uncommitted changes to some credential and key files, such as `.env`, `*.tfvars`, `id_rsa`, and `*.pem`, are excluded. So are uncommitted changes to files managed by a git filter such as Git LFS. A `Left on this machine:` notice lists them, and the session gets the committed version of each, or no file if none is committed. Native Windows has no such exclusion: uncommitted changes to tracked files upload as they are, credential and key files included. Please tell users to stash a file before starting the session if its edit should stay local.

**Comment 4: the shared git config will block this.** Our setup uses an `include.path` entry that points to a file inside the repository. On macOS, Linux, and WSL, Claude Code won't upload such a checkout, so move the file outside the working tree or remove the include. It also refuses when it can't follow a setting that affects attribute rules, such as `core.attributesFile` in an included config file; that message names the setting and the fix.